Fit and odds is the fifth and last check in the go/no-go reference of the grant-rfp-writer skill in Anthropic's Small Business plugin, and it is reached only if the four earlier checks pass. It weighs five things. The first is the incumbent, because a recompete against a satisfied incumbent is usually a no. The others are scope alignment, competition, the cost to bid in honestly counted hours, and award size against effort. On competition, the reference notes that set-aside pools are smaller, while open competitions can draw hundreds.